**Options when between-call notes are too sparse**

At higher effort or deep in a long run of tool calls, a Claude API agent on a model like Claude Fable 5.1 leaves fewer notes for the user. A developer who wants more of them can state the request in the system prompt. Alternatively, the application can track how many steps pass in silence and then prompt Claude with a turn-scoped system message. That second approach is named "Reminding a quiet agent to send progress updates", after the beta progress updates feature that delivers these notes as `thinking` blocks.